The prompt cache key in the Claude API comes from the exact bytes of the rendered prompt up to each `cache_control` breakpoint. A breakpoint is a content block carrying this marker:

```json
"cache_control": {"type": "ephemeral"}
```

Because the key depends on exact bytes, a single byte difference at position N invalidates the cache for all breakpoints at positions >= N.